A terminal is already open in the folder that holds the live deployment for a hotel group's housekeeping tools, and the developer is ready to start a fresh setup there with a different certificate arrangement. The name `mcp-tunnel` is still in every command pasted from the team's notes.

Both habits need changing for a certificate option change on a Claude Enterprise MCP tunnel, which replaces the running install with a second one. Work in a new directory, so that the first install's files aren't overwritten. Choose another install name for the second install as well, and use it in each step and command for that install, in place of `mcp-tunnel`.

The original name and directory are needed again later, because you remove the first install using its own name and directory.